Each week, the part-time marketer at a specialty tea shop assembles notes for the owner by skimming sales dashboards, customer reviews and rival websites. The task takes most of her first morning.

The Claude Small Business plugin includes `/marketing-monday`, which produces one page to start the week on growth: what's working, what customers are saying, and what competitors changed. It runs two skills, each a set of instructions for one task. The growth-pulse skill covers sales by channel, marketing results, customer reviews and three actions for the week. The review-reputation skill gathers reviews and customer feedback into themes.

She needs a Pro, Max, Ultra, Team or Enterprise plan and the plugin added in Claude on the web or the desktop app. After connecting tools such as Shopify, Intuit Mailchimp and TikTok Ads, she types `/` in the chat bar and picks `/marketing-monday`.